A principal investigator wants to send one document to her co-investigators, but her project folder holds several partial files, and she cannot tell which contains the whole protocol.

Step 4 of the clinical-trial-protocol skill in Anthropic's anthropics/healthcare GitHub repository writes two things. It puts the operational, assessment and statistical Sections 8-11 into a new file, `waypoints/04_protocol_operations.md`. It then concatenates all protocol sections into `waypoints/02_protocol_draft.md`. The earlier pieces are `waypoints/02_protocol_foundation.md` (Sections 1-5, from Step 2) and `waypoints/03_protocol_intervention.md` (Sections 6-7, from Step 3).

Once Step 4 has run, the file to circulate is `waypoints/02_protocol_draft.md`. A colleague who only needs the safety assessments or the statistical analysis plan can read `waypoints/04_protocol_operations.md`. According to the skill's README, the protocol is preliminary and professional consultation is required.